**Q: Customer keeps rerunning the setup commands we sent them, and bucket activation keeps being refused. We did delete their old user profile at some point. Related?**

That sequence matches a known case in Enterprise Frontier Safeguards (EFS): a bucket's activation is refused after the platform deleted the customer's user profile. The fix is a fresh registration, done on your side:

1. Delete the bucket's existing registration.
2. Register the customer's bucket again, using their current user profile and a new bucket name.
3. Give the customer the new file and commands from **Finish setup**.

The name must be a new one, and the customer needs the new file and commands rather than those you sent earlier.